**I named my Managed Agents environment `my-dev-env`. Is that name its ID?**

No, the name and the ID are separate. In the Anthropic PHP SDK, the identifier of a new Claude Managed Agents environment is the `id` property of the returned object, and it starts with `env_`:

```php
$environment = $client->beta->environments->create(
    name: 'my-dev-env',
    config: ['type' => 'cloud', 'networking' => ['type' => 'limited', 'allow_package_managers' => true, 'allow_mcp_servers' => true]],
);
echo "Environment ID: {$environment->id}\n"; // env_...
```

`my-dev-env` is just the value you gave for `name:`. The `env_...` value in `$environment->id` is what you pass as `environmentID:` when calling `$client->beta->sessions->create`.